Anthropic's unexpected-editor query for Security posture covers attestations that are recorded, changed, saved again, or cleared by someone outside your list of attestation managers. It reads Compliance API Activity Feed activities, and `allowed_user_ids` is your own list of `user_id` values:

```sql
type == "org_security_control_attestation_updated"
AND actor.type != "system_actor"
AND NOT (actor.type == "user_actor" AND actor.user_id IN allowed_user_ids)
```

A `system_actor` does not fire it, nor does a listed `user_actor`. Every other actor does.